**Before I try Windows-MCP I'd like to read its code. It's MIT licensed with the whole source available, correct?**

That is correct. The full source code of Windows-MCP is available under the MIT license, as stated in its Claude marketplace listing under the feature "Lightweight & Open-Source". The same entry describes the project as having minimal dependencies, which is what accompanies the listing's word "lightweight". Windows-MCP is an MCP server that bridges large language models and the Windows operating system, so the code you would be reading is what lets agents do things such as navigate files and control applications on Windows.